Some customer problems belong with the product or engineering teams. A critical bug that blocks the customer's business is one; a missing feature that is causing a competitive loss is another. The same route applies when a customer's technical requirements are unique and go beyond standard support, or when an integration problem needs engineers to investigate. Anthropic's customer-support plugin gives this list in its `/draft-response` skill, under the guidance on when to escalate.